The operations lead at a travel agency runs agents that handle itinerary changes. She wants them to get better from their past work, but she is unsure whether she is ready to let software rewrite their notes without looking first.

Dreaming in Claude Managed Agents addresses both wishes. It is a scheduled process that reviews agent sessions and memory stores, extracts patterns, and curates memories so that agents improve over time. The developer decides how much control to keep. In one arrangement, dreaming updates memory automatically. In the other, changes can be reviewed before they land, so she could read the proposed edits before they reach the agents' memory. Anthropic launched dreaming on May 19, 2026 as a research preview, and at that time developers had to request access to use it.